**An AI assistant keeps describing my business wrong. Could listings on other sites be the cause, or is it only my own website that matters?**

Listings could well be the cause. The seo-ai-visibility audit checklist in Anthropic's Small Business plugin says mismatched details across listings are one of the most common causes of a business being described wrong by both search and assistants. Its off-site checks cover four sources. Google Business Profile should be claimed and complete, with correct hours and the right categories. Industry directories matter as trade-specific listings that assistants and search both read. Review platforms are checked for presence and recency, not just star count. Local citations, mentions of your business details elsewhere, should match the site's name, address and phone exactly.